An intern archiving old folders for a bakery-chain ordering assistant proposes removing a Terraform file, reasoning that the bucket it describes is being retired anyway and that `prevent_destroy` will catch any accident.

The protection depends on that file. It is the setup file for customer-owned storage, the Enterprise Frontier Safeguards (EFS, in beta) option that keeps a Claude workspace's Sealed Safety Data in a bucket in your own cloud account. When the file is missing, Terraform plans to destroy everything still in the state, and `prevent_destroy` no longer stops it.

Keep the setup file together with its state. If the worry is an automated run, stop the pipeline from applying the file, because a `terraform apply` creates Anthropic's grants again. To end Anthropic's access on Google Cloud, wait until the Anthropic account team confirms that Anthropic has stopped using the bucket, then destroy only the `google_storage_bucket_iam_member` grants.